**Q: New to QuickDesign here. If my talking-head clip just uses the photo I uploaded, unedited, I assume there's no image approval step?**

Correct. The QuickDesign skill (anthropics/claude-plugins-community) has two confirmation gates. Gate 1 is a plan summary before any generation. Gate 2 is your approval of a banana edit, a Nano Banana image edit, before it goes to Seedance R2V (reference-to-video). When a talking-head UGC segment uses the original source reference with no edit, Gate 2 doesn't apply, since nothing new has been rendered for you to approve. Only Gate 1 remains.

One condition comes with this. The skill treats "no banana edit" as a real choice, so Claude should surface it in the plan summary rather than assume it.